`claude_skill_security_scan_completed` is the Claude Compliance API activity, with object `ClaudeSkillSecurityScanCompleted`, recording that a security scan of a skill finished and produced a verdict. It is part of the `GET /v1/compliance/activities` feed. Its required fields include `scan_id`, a string, and `verdict`, which is one of `"pass"`, `"warn"`, `"fail"`, `"unknown"` or `"unspecified"`. When the scanned skill works as a plugin, `claude_plugin_security_scan_completed` is recorded instead.

```
GET /v1/compliance/activities?activity_types[]=claude_skill_security_scan_completed
```